**We want to run uncapped for a busy month and then restore the limit. Would that mean recreating the deployment?**

You can keep the same one. A Claude Managed Agents scheduled deployment (beta) accepts a new `budget`, its per-run spending cap, after an earlier one was removed. This differs from an individual session, where a removed budget can't be set again.

Remove the cap by updating the deployment with `"budget": null`. In Python that is `budget=None`, in TypeScript `budget: null`, in Ruby `budget: nil`, in C# `Budget = null`, and on the CLI `--budget null`.

```python
client.beta.deployments.update(deployment.id, budget=None)
```

When the month ends, update again with a budget object. Budget changes apply to runs started afterward, and sessions already running keep the cap they started with.